Someone browsing the Claude marketplace for a plugin about local search and visibility in AI search will find one described as an "AI visibility and local search intelligence platform". That wording comes from the plugin's own marketplace page, which sits at the address claude.com/marketplace/plugins/local-falcon. The plugin carrying this description is named Local Falcon.